**Q: To be safe I put an enormous number in the advisor's `max_tokens` and got a 400 back. Doesn't the API just clamp it?**

No. On the Messages API's advisor tool (beta, type `advisor_20260301`), a `max_tokens` value above the advisor model's own output cap returns a 400 error. The advisor is the stronger model that your executor model consults, and its valid range runs from a minimum of 1024 up to that model's output cap.

You also don't need to inflate the number to cover several consults. The cap applies independently to each advisor call, so with `"max_tokens": 2048` every call in a request gets its own 2048 tokens of thinking plus text, and nothing is shared between calls. Anthropic recommends 2048 as a starting point.